A fleet-tracking vendor's job raises alarms when a control was logged as failed or as a tolerated risk, but today's results carry no sign-off.

Two rows of the Compliance API's daily Security posture check call this Expected. Both need a newest activity of `attested`, `changed`, or `renewed` and a `null` `attestation`.

Row 8 covers `control_failed`. The `status` is `failed`, any status that the automatic check gives, or, from the end date (`review_date`, in UTC) on, `not_attested`. There is nothing to compare. Act once when `status` leaves `failed` from the end date on.

Row 9 covers `accepted_risk` with a `status` of `passed`, `matches_profile`, or `exceeds_baseline`. Store a placeholder, a record standing in for what one source lacks. Key it on the control alone and keep it apart from stored activities.